After updating Claude Code, a QA engineer named Ravi found that his mod had gone quiet: it used to log presses on controls drawn by every installed mod, and now it ignores those from other mods.

His hook (the handler function registered with `on`) has no `plugin` field in its matcher, the filter passed as the second argument. Since Claude Code v2.1.323, a hook on `ui.press`, `ui.input`, `ui.select`, or `ui.focus` that lacks `plugin` doesn't run for other mods' controls. Likewise, a `ui.render` hook without `plugin` skips other mods' panes and their rows above the prompt. Before that version, a hook with no `plugin` ran for every mod.

On v2.1.323 or later, Ravi restores the coverage by adding the field:

```javascript
on('ui.press', { plugin: '*' }, hook)
```

Naming one mod, as in `{ plugin: 'other-mod' }`, targets just that mod.